A security engineer manages the firewalls in front of two LLM gateways, one behind AWS WAF and one behind nginx with ModSecurity. Claude Code users on both get HTML `403 Forbidden` responses that never appear in the gateway logs, and he wants a narrow change.

The blocks come from request-body inspection, since the XML-style tags and source code in Claude Code prompts match cross-site-scripting body rules. The fix is to exempt the gateway's `/v1/messages` path from that inspection.

On AWS WAF, the rule involved is the `CrossSiteScripting_Body` managed rule. On nginx with ModSecurity, it is the equivalent OWASP CRS body rules. He should confirm the result with a real Claude Code session, because a short curl test passes even while the block is active.